A marketing agency that uses Claude Tag starts a Slack channel for every campaign. Amara wants the agency's Rust automation to register each new channel, look the entry up later and change it as the campaign evolves.

The Anthropic Rust SDK manages Claude Tag Slack channels through a beta organization resource:

```rust
client.beta().organization().claude_tag().slack_channels()
```

To register a channel, Amara calls `create(SlackChannelCreateParams)`, which sends `POST /v1/organizations/claude_tag/slack_channels`. The two later steps address one entry at `/v1/organizations/claude_tag/slack_channels/{id}`. There, `retrieve(SlackChannelRetrieveParams)` uses `GET` and `update(SlackChannelUpdateParams)` uses `POST`.

All three methods return `BetaClaudeTagSlackChannel` when awaited, so a single function can process the result of creating, fetching or updating.